Following a file as it moves through chat in the Zoom Video SDK for Web takes one event per direction. During a download, the handler gets `fileName`, `fileSize`, `progress`, a `ChatFileDownloadStatus` in `status`, `fileUrl`, `senderId` and possibly a `Blob` in `fileBlob`; that event is `chat-file-download-progress`. During an upload, it gets `fileName`, `fileSize`, `progress`, a `ChatFileUploadStatus` in `status`, `receiverId` and possibly a `retryToken` string; that event is `chat-file-upload-progress`. The Zoom plugin in anthropics/knowledge-work-plugins lists both under chat events.

```javascript
client.on('chat-file-download-progress', (payload) => {
  console.log(payload.fileName, payload.progress, payload.senderId);
});

client.on('chat-file-upload-progress', (payload) => {
  console.log(payload.fileName, payload.progress, payload.receiverId);
});
```